**Thinking blocks sent from another account or for another user**

A block made for one end user and sent for another, or one taken out by the consumer-organization binding, is reported by the beta Messages API with the reason `end_user_binding_mismatch`. A block that originated in some other Anthropic organization, AWS account or Google Cloud project is dropped unless the requester is among the block's additional organizations, and the reason is then `organization_binding_mismatch`. Each removal shows up as a `thinking_dropped` entry in `input_transformations`, which needs the `thinking-binding-controls-2026-08-01` beta header.

```json
{"type": "thinking_dropped", "path": "messages.3.content.0", "reason": "organization_binding_mismatch"}
```